The head of IT at a law firm opens a draft AI policy expecting to see which products staff may use, and finds bracketed placeholders where the names should be. This is intended when the draft comes from the policy-starter skill in the ai-governance-legal plugin of Anthropic's claude-for-legal repository. In the substantive rules, every specific threshold, number, named tool, named vendor or escalation contact is marked `[review]`, a flag for a choice that the user has to decide. The skill's own example reads:

"Confidential client data may not be entered into [general-purpose consumer AI tools] `[review — list tools, or reference the approved-tools list]`. Use of such data in [approved firm-licensed tools] `[review — list tools]` is permitted subject to the data handling section."

The user resolves these flags with the attorney.